Comparing session totals for a hiking-trail report sorter, a developer sees that runs which change settings just after the history is summarized cost less than runs that never change anything, and concludes that the timing improves cache reuse.

Anthropic's August 2026 triage-agent test on Claude Sonnet 5 showed the same pattern ($0.75 USD against $0.81 USD per session), and prompt caching was not the cause. Sessions first compacted, meaning earlier turns were summarized, at request 21 to 25, once the prompt passed an 80,000-token trigger; 16 of 21 sessions did so at request 22. Two no-change sessions compacted again near the end. Those second compactions, and the low-effort requests that the after-compaction arm ran before its change, account for the gap. The two arms' re-write costs differed by under $0.01 USD.

The developer should compare cache re-write costs, compaction counts, and effort levels separately.